**The Remove control on the Admins page**

**Remove**, shown next to a name on the Admins page in Claude for Government, revokes that person's tenant admin access, and the change takes effect immediately. The person keeps their account and whatever organization role they have, but loses access to the tenant admin portal. They also can no longer use an emailed sign-in link, unless they are an organization's Primary Owner.